**Q: Write-to-read cost ratio for the prompt cache on Claude Haiku 5.5: same as on Opus 5.5 and Sonnet 5.5?**

No, it's half. A write to the 5-minute prompt cache costs 1.25x the input price on all three models, but their cache read prices differ. At list prices:

| Model | Cache read | 5-minute write versus read |
| --- | --- | --- |
| Claude Opus 5.5 | 0.05x input price | 25 times |
| Claude Sonnet 5.5 | 0.05x input price | 25 times |
| Claude Haiku 5.5 | 0.1x input price | 12.5 times |

This ratio is what you pay when a change invalidates the cache, because the affected part of the prefix gets written again instead of read. Each multiplier is relative to that model's own input price.